The built `report.html` is how the claude-api skill's eval workflow presents results for a Claude app; raw JSON is never what the user is shown. Its builder runs on `node` or `bun`. With neither installed, a markdown table computed from `results.jsonl` (the runner's result rows) takes its place, accompanied by the trace file paths. The table lists case, split and the per-variant mean of the primary metric over status-ok reps, which are the numbers `trajectory/scores.tsv` would hold. Hand-written HTML is not an option in either situation.